# Questions and answers: models, beta status, and setup for Linked billing

**Who pays for Claude usage under Linked billing?**
Your customers do. Each one pays for the usage in your product through its own Claude organization, after you have registered the product once as an OAuth app in the Claude Console.

**Which models does Linked billing support?**

- Fable: `claude-fable-5-2`, `claude-fable-5-1`, `claude-fable-5`
- Mythos: `claude-mythos-5-2`, `claude-mythos-5-1`, `claude-mythos-5`, `claude-mythos-preview`
- Opus: `claude-opus-5-6`, `claude-opus-5-5`, `claude-opus-5`, `claude-opus-4-8`, `claude-opus-4-7`, `claude-opus-4-6`, `claude-opus-4-5-20251101`
- Sonnet: `claude-sonnet-5-6`, `claude-sonnet-5-5`, `claude-sonnet-5`, `claude-sonnet-4-6`
- Haiku: `claude-haiku-5-5`, `claude-haiku-4-5-20251001`

**Must every request carry a beta header?**
No. Linked billing is a beta on the Claude API whose header is `user-profiles-billing-2026-10-01`, and that header is required only when a request sends `billing_policy`.

**What does an app have once setup is complete?**
It has four things: a client ID, client authentication, an operator service account (the non-human account in your organization that bills linked customers), and a default workspace (where requests made with a customer's own access token run). You will also have decided whether to get refresh tokens.